A Claude Managed Agents agent whose job does not need the web can keep the built-in toolset and have its web fetch and web search tools switched off. Each tool gets its own config entry with `enabled` set to false. In the Anthropic Java SDK (beta namespace), those entries are two `.addConfig(...)` calls using `BetaManagedAgentsWebFetchToolConfigParams` and `BetaManagedAgentsWebSearchToolConfigParams`.

```java
var builder = AgentCreateParams.builder()
    .addTool(BetaManagedAgentsAgentToolset20260401Params.builder()
        .addConfig(BetaManagedAgentsWebFetchToolConfigParams.builder().enabled(false).build())
        .addConfig(BetaManagedAgentsWebSearchToolConfigParams.builder().enabled(false).build())
        .build());
```